**What to have ready before improving a Claude prompt**

Someone about to refine a prompt should be able to answer three questions. What counts as success, stated clearly? How will results be tested empirically against that definition? Is there a first draft prompt to improve? Clear success criteria, empirical tests and a draft are the three items that the Claude Cookbook's July 2, 2024 guide "Retrieval augmented generation" records, in its evaluation answers, as the starting conditions for prompt engineering with Claude.